**Q: Linux, `CLAUDE_CODE_SUBPROCESS_ENV_SCRUB` is set. A command in my `excludedCommands` list is hitting file limits anyway. Shouldn't excluded commands be exempt?**

Not from the file limits, in this setup. On Linux, Claude Code 2.1.359 (January 5, 2027) changed `CLAUDE_CODE_SUBPROCESS_ENV_SCRUB` to apply the file limits of `sandbox.enabled`, even to `excludedCommands`. Listing a command there doesn't lift those limits while the variable is set.

Allow the paths the command needs instead:

- `sandbox.filesystem.allowRead` for paths it reads
- `sandbox.filesystem.allowWrite` for paths it writes

Put these entries in your user settings. This particular change was listed for Linux.